**How `${CLAUDE_PLUGIN_ROOT}` expands in a plugin command**

`${CLAUDE_PLUGIN_ROOT}`, the variable holding a Claude Code plugin's absolute directory path, can be used in bash execution (the !` syntax) and in file references (the @ syntax) within a plugin command. The plugin-dev plugin's command-development reference shows this command:

```markdown
---
description: Analyze using plugin script
allowed-tools: Bash(node:*), Read
---

Run analysis: !`node ${CLAUDE_PLUGIN_ROOT}/scripts/analyze.js`

Read template: @${CLAUDE_PLUGIN_ROOT}/templates/report.md
```

It expands to absolute paths in both places:

```
Run analysis: !`node /path/to/plugins/plugin-name/scripts/analyze.js`

Read template: @/path/to/plugins/plugin-name/templates/report.md
```